**Held-back calls in async tools sessions**

A held-back call is a tool call that the server withholds until the client has answered other calls. This can occur in a Claude Managed Agents (beta) session with async tools, the setting that lets the agent work while tools run. The client therefore answers each call it has and doesn't wait for further ones to appear. It also needs handling for every custom tool the agent has and for every call that can need confirmation.